**Turning a multi-step task into an auditable procedure**

Some jobs handed to an AI agent involve several steps and should be carried out consistently, following a procedure that people can audit. Recording those steps as instructions in a skill folder makes the workflow repeatable. The open format for packaging such instructions, with `SKILL.md` as the required file in each folder, is Agent Skills.